**`client.organization().spend_limits().effective()`**

In the Anthropic Rust SDK, `client.organization().spend_limits().effective()` has one method, `list`, which accepts `EffectiveListParams`. The method calls `GET /v1/organizations/spend_limits/effective`. Awaiting it returns `Page<SpendSummary>`, so the items in the page are `SpendSummary` values. The accessor names `spend_limits()` and `effective()` match the last two segments of the URL.

```rust
// params: EffectiveListParams
client.organization().spend_limits().effective().list(params).await;
```